ITGC stands for IT general controls, and the ITGC template in the sox-testing skill of the finance plugin in Anthropic's knowledge-work-plugins repository has five test steps. They are: test user access provisioning and de-provisioning; verify privileged access reviews; test change management approval and testing; verify batch job monitoring and exception handling; and test backup and recovery procedures. Claude supplies this template at step 5 of the SOX testing workflow when that control area is chosen. The skill provides no audit or legal advice, and its workpapers should be reviewed by qualified financial professionals.